# A fixed team of three Claude agents in Python

The Claude Cookbook's async multi-agent orchestration recipe (published June 8, 2026) builds a fixed N-agent team with the Anthropic Python SDK and `asyncio`, using `MODEL = "claude-opus-4-8"`. Fixed means that the roster is written into the code before the run begins. Two helpers defined by the recipe carry the work. `Hub` keeps an inbox and a status for each registered agent. `run_agent` is a tool-use loop that gives an agent two custom tools, `send_message` and `wait_for_message`, and appends waiting messages to the last tool result of each turn.

The team has one lead and two helpers. A `TASKS` dict maps the names `lead`, `helper1` and `helper2` to short persona tasks, and each task becomes that agent's `first_user_turn`.

```python
TEAM_SYSTEM = "You are {name}, one of 3 agents working together (peers: {peers})."

async def run_team() -> str:
    hub = Hub()
    names = list(TASKS)
    for n in names:
        hub.register(n)

    helper_tasks = [
        asyncio.create_task(
            run_agent(
                hub,
                n,
                system=TEAM_SYSTEM.format(name=n, peers=[p for p in names if p != n]),
                first_user_turn=TASKS[n],
            )
        )
        for n in names[1:]
    ]
    try:
        return await run_agent(
            hub,
            "lead",
            system=TEAM_SYSTEM.format(name="lead", peers=names[1:]),
            first_user_turn=TASKS["lead"],
        )
    finally:
        for t in helper_tasks:
            t.cancel()
        await asyncio.gather(*helper_tasks, return_exceptions=True)
```

All three names are registered before any agent starts, and every system prompt tells the agent its own name and those of its peers. The helpers become background tasks. The lead alone is awaited directly, and its return value is the final answer. Once the lead finishes, the `finally` block cancels the helper tasks and gathers them, which ends the run.

In the sample run published with this Claude Opus 4.8 setup, each helper called `send_message` once and `wait_for_message` once. The lead called `send_message` twice and did not wait at all, because both introductions came back attached to the result of its first send.